A TypeScript Agent SDK run can be set to reject every tool call that would otherwise raise a permission prompt, regardless of whether `canUseTool` or an MCP prompt tool is configured alongside. Those rejections surface in the stream as `SDKPermissionDeniedMessage` events, next to the denials Claude Code makes by itself; denials from the `PreToolUse` hook path are not included. The way to get this behavior, on Claude Code v2.1.259 or newer, is to replace the default `permissionPrompts: 'host'` with `permissionPrompts: 'none'`.